The `organization` target, when used in `DELETE /v1/organizations/plugins/{plugin_id}/installation_settings/{target}` in the Claude Enterprise Plugins API, removes an organization-owned plugin's own organization-wide installation setting. The plugin then inherits its marketplace's default installation setting again, and its `organization_installation_preference_inherited` field becomes `true`. From that point the plugin follows any later change to the marketplace default. Settings held by individual groups are unaffected by this deletion.